### Can we shut down our error-reporting form once Claude's fine-tune ships?

*Our attorneys use it to flag poor summaries, and I figured it had served its purpose after the training run.*

Keep it running. Fine-tuning, where Claude is retrained on a curated set of legal documents and corrected summaries, is not a one-time process. Claude goes on producing summaries after launch, and each case where it underperforms is a new example that you can add to refine its capabilities further. Your form feeds that continuous feedback loop, which over time results in a model that is highly specialized for your legal summarization tasks. Fine-tuning Claude is currently available only through Amazon Bedrock.